**We want a nightly TypeScript job that lists our Claude Files API uploads and removes stale ones. My manager is worried every call adds to the bill. Does it?**

No. Listing with `client.files.list()` and deleting with `client.files.delete()` are free operations, and so is uploading. A job that only lists and deletes files isn't charged for those calls.

Billing comes in when a file is used in a message. If a Messages API request references a file by its `file_id`, the file content used in that message is billed as input tokens.

These methods need `@anthropic-ai/sdk` 0.119.0 or later and no beta header, because the Files API is out of beta. It isn't available on Amazon Bedrock or Google Vertex AI.